# Code review: a Python request builder for the Claude API

The helper below builds JSON request bodies for a conversation that replays `thinking` blocks. The Claude API's preserved-thinking prefix check fails a replayed block if the conversation before it has changed. The submitted version:

```python
def prepare(body, allow_tools):
    lifted = [m for m in body["messages"] if m["role"] == "system"]
    if lifted:
        body["system"] = lifted[-1]["content"]
        body["messages"] = [m for m in body["messages"] if m["role"] != "system"]
    if not allow_tools:
        del body["tools"]
    return body
```

**Comment 1: system messages.** Moving a `role: "system"` message up into the top-level `system` field makes all thinking blocks in the conversation invalid. Delete this branch and forward the message in the position the caller chose.

**Comment 2: tools.** Do not delete `tools`. Send `tool_choice: {"type": "none"}` to turn tool use off.

**Comment 3: measuring the fixes.** To see what enforcement costs, set the mismatch behavior, along with the beta `thinking-binding-controls-2026-08-01`. The documented key is `prefix_mismatch_behavior` inside `thinking.block_binding`, with the value `"error"` or `"drop_block"`. Write that name exactly.

**Comment 4: split the change.** Comments 1 and 2 are separate causes. Fixed in a single diff, their effects could not be told apart, and neither could be reverted alone. Land one cause per diff and measure again after each.

After both diffs, with `"drop_block"` set for the measurement runs:

```python
def prepare(body, allow_tools):
    if not allow_tools:
        body["tool_choice"] = {"type": "none"}
    body["thinking"]["block_binding"] = {"prefix_mismatch_behavior": "drop_block"}
    return body
```